**Reply to a teammate: "Our new account wants Claude Fable but not EFS"**

Hi Priya,

Yes, we can serve them through Amazon Bedrock. Enterprise Frontier Safeguards (EFS), which keeps retained prompts and responses in customer-controlled storage, isn't a condition of being one of our end customers. Three things matter here.

One step has to come before their traffic starts. Claude Fable models and Claude Opus 5.6 can be served to end customers without EFS only after we set the retention mode of our AWS account, and it has to be set in each Region we use:

```bash
aws bedrock put-account-data-retention --mode aws_review --region us-east-1
```

The `--mode aws_review` flag is the mode, and `--region` picks the Region that the call configures. If we route these customers through more than one Region, we repeat the command for each.

Their requests carry a single identifier, the ID of the user profile that identifies them to Anthropic. With the Anthropic Python SDK's Bedrock client it looks like this, with no project header:

```python
from anthropic import AnthropicBedrock

client = AnthropicBedrock(aws_region="us-east-1")

message = client.messages.create(
    model="us.anthropic.claude-fable-5-2",
    max_tokens=128,
    messages=[{"role": "user", "content": "Hello"}],
    user_profile_id="uprof_011CZkZCu8hGbp5mYRQgUmz9",
)

print(message.content)
```

For an EFS customer, the same call would also send the ID of their Bedrock project in the `X-Amzn-Bedrock-ProjectIdentifier` header. This customer has no project, so there is nothing to put there.

Please also tell them who holds their data. When an end customer isn't on EFS and their requests are retained, Amazon is the one that stores those requests and reviews them.